**Time estimates: state the worker**

Time estimates that come from Claude Sonnet 5.6 have a usual assumption built in: when you give the model a task, it estimates as if it will do the work itself. Two prompt habits address this. Ask for a timeline explicitly if you need one, and say who will carry out the work. For example:

```text
Give me a timeline for this refactor. Two engineers on my team will do the work.
```